**`/eval-builder classifier`**

`/eval-builder classifier` checks the answers of a custom Claude Approvals classifier before you merge it. Type it at the Claude Code prompt in your terminal, followed by the classifier's name:

```text
/eval-builder classifier change_risk
```

The classifier's `outputs` key has to use `criteria` or `ordinal` types. The general `/eval-builder` requirements also apply: this public beta needs a Claude subscription rather than an API key, Claude Code v2.1.346 or later, telemetry left on, and a full Git clone whose history includes bug fixes or reverts. Organizations with HIPAA enabled can't use it.